**Turning off Slack DMs to Claude for everyone**

If losing direct messages for connected members is acceptable, an Owner can end organization-billed DMs from Slack members without a Claude account by shutting off DMs altogether. Afterward nobody can DM Claude, whether or not they have connected a Claude account, and Claude is reachable only in channels. To do this, go to `claude.ai/admin-settings/claude-tag`, select **Edit** on the **Direct messages** row, and turn off Claude Tag's **Allow direct messages** toggle.